Claiming that two options together disable a check requires evidence from code, since names, documentation and configuration intent are never accepted as grounds. The proof states the smallest change from the default configuration that triggers the effect and shows, using the loader's and validator's code, that no error, warning or documented description covers it. It traces the values from load through normalization to the decision point, quotes the connecting code verbatim with file:line, and gives exact option names, values and source layer. Step 6, "Prove every finding", of the Claude Security plugin's configuration interaction audit sets these requirements.